"Does the company behind this tool follow a recognized standard for managing information security?" An IT administrator at an architecture firm was asked this by a partner who had seen Claude for Work on the software budget. The administrator remembered an ISO number but was unsure which one, or which year.

The credential that answers the question is ISO 27001:2022, which covers Information Security Management. Anthropic maintains it for commercial products such as Claude for Work and the Anthropic API.

Because Anthropic holds two ISO credentials, the number is worth getting right. ISO 27001:2022 is the one for Information Security Management, while ISO/IEC 42001:2023 is the one for AI Management Systems. The administrator can cite the first by its full name and request copies of compliance documentation through Anthropic's Trust Portal.